Storing a placeholder straight away, with nobody reviewing it, is correct in one situation for rows 10 and 11 of the decision table. Those rows cover cases where the Compliance API's Security posture response points to an attestation that your stored Activity Feed activities lack, and the placeholder is the record that stands in for the missing activity. On later runs you read the feed again and wait 15 days before storing and flagging it. The wait and the review are both skipped on your first run of the daily check for that organization.